One attempt by the student has to come first: only then may Claude offer to supply the framework rule for that part of a clinic memo. Until that point the student drafts every rule statement from their own research and receives feedback on it, while Claude provides the Issue, Rule, Application, Conclusion (IRAC) structure and a list of research gaps. These instructions make up the `guide` posture, which the `memo` skill in Anthropic's Claude for Law School Clinics (legal-clinic) plugin uses by default.